Four rotation values are listed for a custom frame in the Windows Send Raw Video example of the partner-built Zoom plugin (anthropics/knowledge-work-plugins): 0, 90, 180 and 270. The same example defines the length argument as width × height, which is the Y plane size, and says NV12 frames may pass `nullptr` for both the U and V buffers. These notes apply to the `rotation`, `frameLength`, `uBuffer` and `vBuffer` parameters of `sendVideoFrame`.

```cpp
char* uBuffer,         // U plane (can be nullptr for NV12)
char* vBuffer,         // V plane (can be nullptr for NV12)
int frameLength,       // Y plane size (width * height)
int rotation           // 0, 90, 180, 270
```